**Cache breakpoints in the Claude API: four in total**

A cache breakpoint is a marker in a request that tells prompt caching where a reusable prefix ends. Anthropic's article "Best practices for computer and browser use with Claude" (May 13, 2026) says the Claude API supports four of them in total, and that caching only helps when they land on content that recurs across turns. Placing all four on a stable prefix, meaning the system prompt and tool definitions, wastes them. That prefix never invalidates, so a single breakpoint covers it.